# Worksheet: how far does each Safety Cases credential reach?

Before handing someone a credential, measure it along two lines: which data it opens and what else it permits. This worksheet covers the Safety Cases API, a beta part of the Compliance API for cases that Anthropic sends an organization.

| Credential | Platform | Reach |
| --- | --- | --- |
| Console Admin API key with Safety Cases access | Claude Platform | Its own organization's cases, plus all other Console Admin API key powers, such as managing workspaces |
| Key with `read:org_audit` | Claude Platform | Where the API is available, its own organization's Safety Cases and Safety Notices, only if the organization has a parent organization; in some organizations, flagged messages too |
| Key with `read:compliance_user_data` | Claude Platform | Flagged messages, in some organizations |
| IAM principal with the Safety Case actions | Claude Platform on AWS | Every workspace |
| Caller with the Safety Case permissions | Claude Models on Google Cloud (Anthropic managed) | Every workspace |

**Notes on the rows**

- The admin key is not confined to Safety Cases, so giving it to a case-handling script also gives that script administrative abilities.
- Among the keys in rows two and three, some can read flagged messages from every organization under their parent organization.
- On AWS, the principal signs in with AWS credentials and additionally needs the two AWS STS actions required of all callers. Limit who receives the Safety Case actions.
- On Google Cloud, anyone holding `roles/claude.admin` has the permissions, since the role includes them. That caller uses Google Cloud credentials against the base URL without the workspace, with a path such as `/v1/compliance/review/cases` appended. Limit these grants as well.